Some Kubernetes network plugins allow a pod to connect to its own node, so that route needs a test on any cluster that hosts Claude Code runners. Name lookups and the cloud metadata endpoint need an explicit block, applied to whichever account or pod the sessions run as, and they belong in the same test. This work falls to the administrator because the self-hosted Agent Proxy, currently a public beta, leaves DNS, the metadata server, and the pod's node outside what it closes.